**Q: Am I right that keeping tokens only in memory is a bad idea for a multi-tenant Zoom webhook router built on Rivet? It worked fine in my first test.**

You're right. The rivet-sdk skill in the partner-built Zoom plugin (anthropics/knowledge-work-plugins) lists an in-memory-only token store as a risk for its multi-tenant event router scenario, because the tokens are lost on restart. The scenario specifies external token and state stores.

The skill names a second risk: missing idempotency for retried webhook events. Idempotency means that handling the same event again does not repeat its effect. The router's flow ends by persisting audit and retry state, after it has executed the routed API action.